Setting `service_tier` to `"auto"` on a Claude Messages API request does not by itself get that request prioritized over other traffic. The value uses prioritized capacity only if such capacity is available, and otherwise falls back to the organization's other capacity. What supplies the prioritized capacity is a Priority Tier commitment, and Anthropic has stopped selling those. As a result, Priority Tier, part of the legacy service tiers feature, is limited to organizations that already hold a commitment and have not passed its contract end date.